Who raises the rate limit for Claude in Microsoft Foundry when a workload outgrows it? Consider a product whose traffic has grown until `429 Too Many Requests` shows up regularly, even with exponential backoff and retries in place. The team can ask for a rate limit increase, and that request goes through Azure: either the Azure portal or Azure support.